**Q: For nested objects in the Managed Agents Go SDK, like a credential in a vault or a resource on a session, which ID comes after `ctx`? It seems to flip between calls.**

It does flip across these four Claude Managed Agents (beta) calls. Adding a credential and listing resources take the parent ID positionally. The two update calls take the child ID positionally and move the parent ID into the params:

| Call | Positional ID | Parent ID in params |
|---|---|---|
| `Vaults.Credentials.New` | `vault.ID` | none |
| `Sessions.Resources.List` | `session.ID` | none |
| `Vaults.Credentials.Update` | `credential.ID` | `VaultID` |
| `Sessions.Resources.Update` | resource ID | `SessionID` |

```go
listed, err := client.Beta.Sessions.Resources.List(ctx, session.ID, anthropic.BetaSessionResourceListParams{})
if err != nil {
    panic(err)
}

_, err = client.Beta.Sessions.Resources.Update(ctx, listed.Data[0].ID, anthropic.BetaSessionResourceUpdateParams{
    SessionID:          session.ID,
    AuthorizationToken: "ghp_your_new_github_token",
})
if err != nil {
    panic(err)
}
```

In this snippet `session.ID` appears as the positional argument first and as `SessionID` second.